**Tracing a replayed block through the Claude API**

To follow what happens to earlier reasoning sent back to the Claude API, start with the models involved and look at the messages second. The API's opening question about a `thinking` block is one of compatibility: does the model serving this request read blocks written by the producing model? Only afterwards does it ask if everything in the conversation ahead of that block is as it was. In preserved thinking, these questions are called the model check and the prefix check, in that sequence.